A video-editing service has an agent that should process clips on the company's own render machine. The agent exists already, but the developer has nothing yet that tells sessions to run their commands on that machine.

The missing piece is a self-hosted environment in Claude Managed Agents (beta). It serves as a work queue: sessions that target it wait until a worker process on your infrastructure claims them and runs their tool calls. With the Python SDK, pass the type `self_hosted` in `config`:

```python
client = anthropic.Anthropic()

environment = client.beta.environments.create(
    name="self-hosted", config={"type": "self_hosted"}
)
print(environment.id)
```

The Claude Console offers the same result without code. Open the Environments page at `platform.claude.com/environments`, click **Create environment**, and pick **Self-hosted** under **Hosting**. Either way, keep the environment ID, because the worker on the render machine and each new session both need it.